**Q: I keep hitting Ctrl+S out of habit in Claude Code and I'd love for it to do nothing. I'd also like Ctrl+E to open my editor. How do I turn one key off and assign another?**

Both changes go in `~/.claude/keybindings.json`, which `/keybindings` creates or opens. Mapping a keystroke to an action name binds it, and mapping a keystroke to `null` unbinds it:

```json
{
  "bindings": [
    {
      "context": "Chat",
      "bindings": {
        "ctrl+e": "chat:externalEditor",
        "ctrl+s": null
      }
    }
  ]
}
```

The block targets `Chat`, the context for Claude Code's main chat input area. There, `Ctrl+E` now opens an external editor, and `Ctrl+S`, which stashes the current prompt by default, is unbound.